When PHP code that streams from the Claude API fails with `Unknown named parameter $model`, the installed SDK is too old for the call style. Releases of `anthropic-ai/sdk` up to v0.4.0 expected one `$params` array. Running `composer require "anthropic-ai/sdk"` upgrades the package, and from v0.5.0 onward a named-parameter call to `createStream` like this one works:

```php
$stream = $client->messages->createStream(
    model: 'claude-opus-5-6',
    maxTokens: 64000,
    messages: [['role' => 'user', 'content' => 'Write a haiku']],
);
```